**What the safety back-and-forth contains**

A developer at a sports-news publisher is building an internal page for editors to follow safety matters that Anthropic raises about their headline generator. He starts a layout with a large box for the offending prompt, expecting each record to carry it.

The records belong to Safety Correspondence in Enterprise Frontier Safeguards (EFS, in beta). The term covers three things together: Safety Cases, Safety Notices, and the Safety Case Responses that the customer writes. The customer's team can read it, and so can Anthropic. None of the three ever contains the customer's prompts or responses.

His prompt box can't be filled from Safety Correspondence. The conversation text lives in Transcripts, the readable copies of prompts and responses written for the team, and a Safety Case includes references to the related Transcripts. The page can follow those references to show the text.